**Two add-on folders in two places**

At a logistics firm, Tomasz writes a dispatch assistant with the Claude Agent SDK. One bundle of extras sits inside his project folder, and a second bundle from another team sits elsewhere on the disk. He is about to merge the two folders by hand because he believes that a session can take only one.

The merge is unnecessary. These bundles are plugins, packages that add skills, agents, hooks or MCP servers to Claude Code. The Agent SDK's `plugins` option is a list of local file system paths, and it supports multiple plugins from different locations. Every entry needs a `type` field, and that field must be `"local"`, which is the only value the SDK accepts. In TypeScript, the `options` object passed to `query()` looks like this:

```typescript
options: {
  plugins: [
    { type: "local", path: "./my-plugin" },
    { type: "local", path: "/absolute/path/to/another-plugin" }
  ]
}
```